IP allowlisting, in beta for Claude Platform and Claude Enterprise organizations, denies covered requests whose public address isn't listed, so it calls for a full inventory of networks first. Record each one that servers, CI and users connect from, and count the network you are on right now. Data centers, CI systems, offices, VPNs, proxies and the workers of any self-hosted sandboxes all belong on it, with their public IPv4 and IPv6 addresses. Be aware that home and mobile addresses can often change with no notice.